`EventSendParams` wraps the events that a Java client sends to a Claude Managed Agents session through the beta API. For a custom tool result, the result event goes into `addEvent(...)`, and the built params go to `send` along with the session id.

```java
import com.anthropic.models.beta.sessions.events.BetaManagedAgentsUserCustomToolResultEventParams;
import com.anthropic.models.beta.sessions.events.EventSendParams;

client.beta().sessions().events().send(session.id(), EventSendParams.builder()
    .addEvent(BetaManagedAgentsUserCustomToolResultEventParams.builder()
        .customToolUseId("sevt_abc123")
        .addTextContent("All 42 tests passed.")
        .build())
    .build());
```

With the Anthropic Java SDK, this call comes after the event's `evaluated_permission` has been checked and any `ask` confirmed. A `deny` call is never answered.